**I run Claude Code on Linux hosts. Is there isolation for the subprocesses it spawns, and can I put a ceiling on how many times scripts get invoked in one session?**

Claude Code 2.1.98 (April 9, 2026) added both, each tied to its own environment variable. Subprocess sandboxing with PID namespace isolation applies on Linux when `CLAUDE_CODE_SUBPROCESS_ENV_SCRUB` is set, so it depends on both the platform and that variable. The ceiling comes from `CLAUDE_CODE_SCRIPT_CAPS`, which limits script invocations per session. Reach for the first variable when you want subprocess isolation and the second when you want to cap invocations.